To manage user access securely and keep provisioning control centralized, an organization using Claude can rely on a pair of controls that Anthropic listed on September 10, 2024 under the heading "Enterprise-grade control." The pair is single sign-on, abbreviated SSO, together with domain capture. Both are part of the Claude Enterprise plan, which Anthropic announced that day.